A junior developer finds a working CSV link for a CMS dataset in the browser and is about to paste it into the download script.

The reference guide of the fraud-detection skill in anthropics/healthcare says not to. For sources of kind `cms-catalog`, the datasets listed on data.cms.gov, the download URL must never be hardcoded. It is resolved instead from the catalog file:

```
https://data.cms.gov/data.json
```

The dataset is found by matching its title with a regex, and the latest CSV `distribution` in that entry gives the file to download. For opt-out data, for example, the title is `Opt Out Affidavits`. The reason is that CMS rotates the GUID, the unique identifier in the path, while the catalog always carries the current release path even after a rotation.